Priya runs an internal proxy that carries her company's Claude Code traffic. She wants a dashboard that groups API requests by coding session, and she does not want the proxy to open and parse every request body to find out which session a request belongs to.

Claude Code 2.1.86 added a header for this purpose. Its API requests carry `X-Claude-Code-Session-Id`, so a proxy can aggregate requests by session by reading that header, with no body parsing.

A second header arrived two releases earlier for a different job. Claude Code 2.1.84 added `x-client-request-id` to API requests for debugging timeouts. Priya groups her dashboard on `X-Claude-Code-Session-Id`, and when a developer reports a request that timed out, she looks at `x-client-request-id`.